Kwame's cleanup job loops over his company's Plugins to reset each one to its marketplace default, and about half of the calls come back as 404. The Plugin IDs are copied correctly, so he suspects a bug in his URL.

The URL may be fine. His job calls Remove Plugin Installation Setting in the Claude Enterprise Plugins API, `DELETE /v1/organizations/plugins/{plugin_id}/installation_settings/{target}`, and that endpoint answers 404 whenever the target holds no setting of its own. A Plugin that already inherits its marketplace's default has no `organization` setting, so a request with `target` set to `organization` finds nothing to delete. An RBAC Group without its own setting for that Plugin produces the same status. Kwame should keep one other cause in mind: a member-owned Plugin also returns 404 from this endpoint.